Schema compilation and complexity limits both belong to the schema rules that apply to structured outputs on Claude Platform. Complexity limits bound how complex a JSON schema may be, and schema compilation is a separate subject in the same rules. Structured outputs make Claude's response follow the schema given in `output_config.format`. The feature is stable on the Claude API, Amazon Bedrock, Claude Platform on AWS, Claude Models on Google Cloud and Microsoft Foundry, for supported models such as `claude-opus-5-6`.